**How to get started with Claude in Chrome**

These steps reflect Anthropic's guidance of August 12, 2026, the day it announced that the side panel of the Claude in Chrome browser extension runs a Claude Cowork session.

1. **Check the plan.** At the announcement, Max and Team plans had the new side panel, and Pro users were due to receive it over the coming weeks. On Enterprise plans, Claude in Chrome is off by default. An admin can turn it on and can limit it to approved domains.

2. **Install the extension.** It is distributed through the Chrome Web Store.

3. **Sign in and open the side panel.** This completes the setup that Anthropic describes.

4. **Begin on trusted sites.** Anthropic recommends this because of prompt injection, an attack in which instructions hidden in web content redirect Claude. The company describes the threat as a moving target, and says that it continues to hunt for new attacks and builds the findings into each model it releases. Its safety guide lists more best practices.

5. **Decide whether to use "automatically approve."** With this setting, Claude works through the task and does not stop to request permission at each step. A separate check runs before any consequential action, with form submissions, sent messages, and file downloads as Anthropic's examples. The check reviews the action against what the user first asked for and blocks anything that does not match. Anthropic cautions that its measures reduce the risk without eliminating it.